# Self-Test: Prompt Caching with the Claude Python SDK

Answer each item before reading the solution. All items concern `client.messages.create` in the `anthropic` Python SDK, where prompt caching is enabled with the `cache_control` setting.

**1. A developer resends a long contract template with every question. Which feature helps, and by how much at most?**
Prompt caching helps. It is meant for large context of this kind and can save up to 90% on costs.

**2. What is the smallest edit that enables it?**
Add one top-level argument. This is automatic caching, the recommended approach, and it caches the request's last cacheable block without any per-block markers:

```python
response = client.messages.create(
    model="claude-opus-5-6",
    max_tokens=16000,
    cache_control={"type": "ephemeral"},
    system="You are an expert on this large document...",
    messages=[{"role": "user", "content": "Summarize the key points"}],
)
```

**3. When is the top-level argument not the right tool?**
It is the wrong choice when fine-grained control is needed. In that case `"cache_control": {"type": "ephemeral"}` goes on the specific content blocks instead.

**4. Questions arrive roughly twenty minutes apart. What should change?**
The default time-to-live (TTL) of 5 minutes is shorter than that gap. An explicit `ttl` on the block keeps the entry for 1 hour:

```python
system=[{
    "type": "text",
    "text": "You are an expert on this large document...",
    "cache_control": {"type": "ephemeral", "ttl": "1h"},
}]
```

**5. A colleague inserts the current time at the top of the system prompt. What happens?**
Caching is a prefix match, so the changed bytes invalidate everything after them. A longer TTL does not fix this; the system prompt has to stay byte-for-byte the same.